# Threshold Compaction on Microsoft Foundry: Choosing a Hosting Option

Threshold compaction is a Claude Platform feature in which the API automatically summarizes older conversation context on the server once input tokens reach a set threshold. Microsoft Foundry offers Claude in two hosting arrangements, hosted on Anthropic and hosted on Azure. Both carry threshold compaction in beta, but they cover different sets of models, so the model you plan to run can decide the hosting question.

**Either option works** if your model is one of these seven, which make up the entire Azure-hosted list and also appear on the Anthropic-hosted list:

- Claude Opus 5.5, Claude Opus 5, Claude Opus 4.8
- Claude Sonnet 5.6, Claude Sonnet 5.5, Claude Sonnet 5
- Claude Haiku 5.5

**Only Foundry hosted on Anthropic is listed** if you need one of these:

- Claude Fable 5.2, Claude Fable 5.1 or Claude Fable 5
- Claude Mythos 5.2, Claude Mythos 5.1 or Claude Mythos 5
- Claude Opus 5.6, Claude Opus 4.7 or Claude Opus 4.6
- Claude Sonnet 4.6

The gaps do not follow model age. Claude Sonnet 5.6 is supported with Azure hosting while Claude Opus 5.6 is not, and Claude Opus 4.8 is supported there while Claude Opus 4.7 is not. Check the exact version instead of inferring from the family name.

The API surface does not separate the two options. Each lists threshold compaction for the Messages API alone, and neither has a Managed Agents entry. Since the Messages API is the route in both cases, requests opt in the same way: send the beta header `compact-2026-01-12` and add a `compact_20260112` edit to `context_management.edits`.